**Our lab PCs are shared by several staff accounts. If one person uses Claude Desktop on third-party (3P), can the next person who logs in read their conversations?**

Not from a standard account. Claude Desktop on third-party (3P) keeps conversations, settings, and credentials on the device in its application-data directory, and other standard OS accounts on the same machine can't read the files there. Administrators are the exception: anyone with admin rights on the machine can read them.

How the protection is applied depends on the platform. On macOS and Linux, the app creates the directory with owner-only permissions. On Windows, the directory takes the permissions of the user's profile. If people on a shared machine hold administrator rights, they can open each other's Claude Desktop files.